**Q: If I tweak the prompt in the CopilotKit finance assistant quickstart and run `ant apply` again, won't I end up with a second agent?**

You won't. A bare `ant apply` reconciles every file that the lockfile, `claude-lock.json`, tracks, and it publishes a new version of the same agent. In this Claude Managed Agents quickstart the agent is created once and referenced by ID on every session, so the command is rerun only to change the agent's definition.

The procedure has three steps. Edit the file under `agents/` or `environments/`, then publish the change:

```sh
ant apply
```

Finally, restart the server, because it pins sessions to the version recorded in the lockfile.